Priyanka leads developer tooling at a logistics firm and was away for the middle of December 2026. She wants to know which small Claude updates arrived in that stretch and who on her team they matter to. Anthropic's changelog post "Also shipped this week: December 14–18," dated Dec 19, 2026, covers that week and sorts its updates into two groups, one for developers and one for admins. Its opening summary picks out three highlights. Developers can use the keyboard to select text and open links in Claude Code's fullscreen mode. Developers can also bring back older messages in VS Code. Admins can set up company sign-in for Claude Code through their organization's LLM gateway. Priyanka forwards the first two items to her engineers and the third to the colleague who manages sign-in.